Before each release, Hiro's manager asks for one number showing how the support assistant performed. Hiro already has Claude labeling each reply 'correct' or 'incorrect', but he has been tallying the labels by hand.

The Claude Cookbook recipe "Building evals" (March 3, 2024) computes the score of a Claude-graded eval as the percentage of 'correct' labels. In Python:

```python
grades = [
    grade_completion(output, question["golden_answer"])
    for output, question in zip(outputs, eval, strict=False)
]
print(f"Score: {grades.count('correct') / len(grades) * 100}%")
```

In this code `eval` is the list of test questions, each with a `golden_answer` describing what a correct reply contains, and `outputs` holds the model's replies in the same order. The `grade_completion` function sends a reply and its golden answer to Claude and returns the label. Counting the 'correct' entries, dividing by the total and multiplying by 100 gives Hiro his figure.